Setup hours and cycle times by work center come, as candidate machining data, from a routing or cycle-time export and feed Step 7 when a plant sets up Claude for Manufacturing. Vocabulary and machine classes are drawn from an asset register, which serves Steps 3 and 7. Source identity, cadence, timezone hints and shift times are taken from tabular exports for Step 3. The shift pattern comes from a shift calendar or HR document for Step 4, though such a file only hints at the day boundary. The `onboarding` skill's document intake step makes these assignments.